Attaching and editing get different treatment when an organization limits manual Claude Tag changes. A person cannot attach or detach a Claude Tag Bundle (the way Claude is given access to things like repositories), but can still edit a Bundle's contents, so Claude's access may end up wider than your automation set it. Plan for this gap if your Claude Enterprise organization pairs the beta Claude Tag API with Claude Tag read-only mode.